**Questions a builder might ask about the Salesforce Headless 360 MCP Server**

*Where is this server listed?*
It appears in the Claude marketplace on claude.com under the title "Salesforce - Beta", with an "Add to Claude" link. The listing refers to it both as the Salesforce MCP Server and as the Salesforce Headless 360 MCP Server. MCP is short for Model Context Protocol.

*Does it offer anything to people who set up Salesforce?*
Yes, according to the listing. Besides describing uses for knowledge workers, it says that builders can use the Salesforce MCP Server to configure and customize Salesforce.

*Which tools does the listing name?*
There are four, given in this order:

1. `describe`
2. `discover`
3. `dispatch`
4. `dispatch_readonly`

Two of the names begin with `dispatch`, and they are separate entries. The listing gives the tool names alone, without descriptions.

*What is the server's release status?*
The Salesforce Headless 360 MCP Server is a Beta Service. The listing says so directly, and the word Beta is also part of the plugin's title.

*Where can a builder read more?*
For further detail, the listing points to developer documentation hosted on developer.salesforce.com. The full address is https://developer.salesforce.com/docs/platform/hosted-mcp-servers/guide/headless-360-mcp.html.